**`programs.efs` and `user_profile.program_status_updated`**

`programs.efs` and `user_profile.program_status_updated` are the two Claude Platform mechanisms that report a customer's status in Enterprise Frontier Safeguards (EFS) to a platform that offers EFS to its customers. The first is a field on the customer's user profile, and it holds the status itself along with the features that the approval covers. The second is a webhook event, and it tells the platform that a customer's EFS status might have changed.